`id` and `display_name` serve different purposes on a Claude Enterprise custom role returned by the Admin API. The `id`, a value such as `rbac_role_01CdEfGhIjKlMnOpQrStUv`, is what to save as a lasting reference to the role. The `display_name` is where the role's name is read. For a role provisioned by Anthropic, that name can differ from the label shown in claude.ai, and Anthropic might change it.